Virtual Puppet Theater is a browser-based app that turns webcam video and voice into a dynamic, interactive puppet show. A real-time animated puppet mirrors the user's movements, and a second, AI-driven companion puppet banters with the user. Spoken prompts can transform the scenery and spawn 3D props on the fly. Full stack developer Rene Hangstrup Møller built it, and it won the Most Creative Use of Opus 4.7 prize at Anthropic's Built with Opus 4.7 Claude Code hackathon, whose winners were profiled on June 15, 2026.